A developer who wants to run Claude Managed Agents on their own server has two possible starting points. If they belong to a Claude Console organization that was already granted access, they sign in at https://platform.claude.com and switch to that organization. Otherwise, the step is to contact the Anthropic account team, which handles access requests for self-hosted Claude Managed Agents.